**Keep only your organization ID and restrictions on disk**

**Keep only your organization ID and restrictions on disk** is an Enterprise Admin Console switch that shrinks the configuration copy Claude Desktop keeps on each device. With it on, the copy holds only the organization ID and restrictions. To reach it, open **Organization settings**, then the **Telemetry & updates** page under **Desktop 3P**. Claude Desktop releases before 2.7032.0 ignore the switch and keep the whole configuration except secrets.